The `cold-start-interview` skill of Anthropic's product-legal plugin (claude-for-legal repository) closes Part 2, on the review process, with a conditional offer. If the user did not upload a framework or past reviews, Claude is told to ask: "Want me to write this up as a standalone launch review framework you can share and maintain?" The document would hold the content just captured, namely the user's categories, risk calibration and house format, in a form that can be circulated or handed to a new hire.